**Q: I administer two Claude organizations, and I set up add-in sign-in for one of them. A user picked the other one, and now Claude for Word says "Claude isn't available for your organization here". How does he get out of that?**

Have him select "Sign out" and sign in again. In the Claude for Microsoft 365 add-in, that message means the member can't use add-in sign-in in the organization that they chose, and choosing another of your organizations is one cause. On the second attempt, if the browser page asks for an organization, he picks the one that you set up in the Enterprise Admin Console, which shows "Enterprise 3P" under its name. He should select "Authorize" only when "Authorizing for" shows that name.